Atlassian API tokens expire, and the longest lifetime one can have is one year. That limit applies to the token stored in the Claude Tag Jira & Confluence connector, which lets Claude work with Jira issues and Confluence pages. A Claude Tag admin should plan ahead: create a new token, then rotate the connector's credential to it before the old token lapses.